**`cma-sandboxes` filters destinations, not content**

`cma-sandboxes` decides which hosts a Claude Managed Agents (beta) sandbox on your Kubernetes cluster can reach. The Helm chart has no say over what gets sent to them. Code in a sandbox can therefore call `api.anthropic.com` using a Developer API key of its own and move data out through features that contact other servers, the MCP connector being one. Stopping this takes a proxy outside each sandbox that forwards only that session's API calls, plus a block on every other route to the API.